**Tool recaps in the system prompt**

A tool recap is a prose list in the system prompt that restates the tools available to Claude. It adds tokens and no information, because the Claude API already renders the tool schemas into the request, so it should be removed. In the Claude Cookbook's cost optimization example of August 9, 2026, dropping the recap saved 392 tokens, taking the prefix from 2,517 to 2,125. That recap was built with this Python code, where `TOOLS` is the list of tool definitions:

```python
tool_recap = "\n\nAVAILABLE TOOLS:\n" + "\n".join(
    f"- {t['name']}: {t['description']}" for t in TOOLS
)
```